Before recommending a new tool to her team, an engineering lead at a software company wants to know what it actually covers. Her developers are connecting their product to GoCardless and have questions of several kinds: which API address to call, how such connections are usually structured, how webhooks (event notifications sent to an application) fit in, and what working code looks like. The listing for the GoCardless plugin in the Claude marketplace speaks to each of these. According to that listing, the GoCardless MCP, the listing's name for what supplies this knowledge, provides "comprehensive knowledge of API endpoints, integration patterns, webhooks, and code samples across all supported languages." Those four areas match her team's four questions. The word "comprehensive" is the listing's own description, and the language coverage it claims extends to supported languages.